**Adding capabilities beyond the core Model Context Protocol**

Some functionality is not part of the core of the Model Context Protocol (MCP). It may be a self-contained feature like authentication, logic that is specific to one industry, or an idea still being incubated for potential inclusion in the core. MCP defines such modular, specialized or experimental capabilities as optional additions to its specification, and these additions are called MCP extensions.